Marta has just taken over platform administration at a logistics company. Her predecessor left a spreadsheet of cloud key setups that were registered with the company's Anthropic organization, and she doubts that it is current. She wants the real inventory straight from the system.

The Claude API has an endpoint for this in the organization part of its beta reference: List External Keys. A request to `GET /v1/organizations/external_keys` lists the external key configs in the caller's organization, so the answer covers the organization that Marta's credentials belong to.

```bash
curl https://api.anthropic.com/v1/organizations/external_keys \
    -H 'anthropic-version: 2026-10-21' \
    -H "Authorization: Bearer $ANTHROPIC_API_KEY"
```

The configs arrive in the response's `data` array. If `next_page` is not null, more results remain, and Marta passes that cursor as `?page=` to collect them before she compares the list with the spreadsheet.